Users with Claude Sonnet 4.6 chats on Free, Pro, Max, or Ultra plans needed another model ahead of December 8, 2026, the day Sonnet 4.6 was set to leave the model selector. Anthropic's advice, published in a changelog entry on November 24, 2026, was to move those chats before that date. The model it named for the switch was Claude Sonnet 5.5.